Teachers consistently flag dense walls of text, according to the instructions of one of Anthropic's skills for K-12 teachers, and its response is that "Structure beats prose." In practice this caps paragraphs at 3 sentences; anything beyond that gets split, listed or arranged side by side. It also limits each bullet to a single-idea fragment of roughly 15 words at most, with no semicolon-linked clauses. These limits are the density rules that the `k12-lesson-differentiation` skill in the k12-teacher-skills repository applies to every document.